If Sam takes Claude Code 101 on academy.claude.com, Anthropic's Claude Academy site for courses on using Claude, a single record ties Sam to that course. The record covers one member and one course only. It is known as an enrollment, and when a Claude Enterprise organization (one without HIPAA readiness enabled) lists it through the Admin API, it arrives with the object type `academy_enrollment`.